**When a wildcard allow rule no longer settles a command**

A shell command matched by a wildcard allow rule in Claude Code may still go to the safety check. From version 2.1.326, released November 16, 2026, this applied to some rules, for example one naming no program or one beginning with `$HOME`. Calls matched by a wildcard rule with a Windows backslash path as its program could be blocked too, while exact rules still allowed their commands; restoring rules beginning with `.\` was announced as planned. All of this concerns auto mode.